**Incident review: the reasoning panel that stayed blank (Claude API, streaming)**

*Goal.* A tutoring app was built on the pattern of Anthropic's example "Streaming thinking summaries": print a summary of Claude's thinking (its reasoning before an answer) as the summary streams in, then print the answer.

*Symptom.* Answers appeared, but the panel above them was empty. Logged responses held `thinking` blocks with a signature and no text.

*Cause.* The request's `thinking` field, which configures thinking, did not set `display`. The team had assumed one platform-wide default. The default is chosen per model, and many models use `"omitted"`.

*Fix.* The request now states the setting:

```json
{
  "thinking": { "type": "adaptive", "display": "summarized" }
}
```

The team also checked `capabilities.thinking.types` in the Models API, since the effect of a `thinking` value varies by model, and a model with only extended thinking (deprecated) rejects adaptive thinking with a 400 error.

*Remaining behavior.* On Claude Opus 5.6 and Claude Sonnet 5.6, each summary arrives after the reasoning ends, and no request setting changes that. Those two models can also return an empty block under `"summarized"`, even in a response that ends normally. The panel therefore tolerates late or missing text, and the stream stays open. An estimated token count, in beta, can show progress during the wait.

*Follow-up.* The renderer now selects blocks by `type` and takes the answer from `text` blocks. Stored history keeps every `thinking` and `redacted_thinking` block as received. Messages are assembled with the SDK's helper so that the `signature_delta` event is kept and the blocks can be sent back on the next turn.